During storms, the database behind a ferry operator's rebooking assistant times out, and the handler for agent notifications returns errors in bursts of dozens, with successes in between. The developer starts building a counter to warn him before the number of failures gets the endpoint switched off.

No such number exists. A Claude Managed Agents webhook endpoint has three auto-disable triggers. Two act immediately: a `3xx` response and a URL that resolves to a non-public IP. The third, sustained failure, depends on how long deliveries have failed continuously, not on a delivery count, and it sets `disabled_reason` to `auto-disabled after sustained delivery failures`. A single `2xx` response resets the window, so bursts broken up by successes, or one flaky event, cannot disable the endpoint.

Time since the last `2xx` is the more useful thing to watch. Individual events are still dropped after their last failed attempt.